ARAG Spain Insurance Products, the ARAG Spain connector for Claude, has approved product sources available in three languages: Spanish, Catalan and English. Its Claude marketplace listing says that other compatible languages may be supported, under one condition. Responses in those languages must remain grounded in documentation that ARAG has approved.